**A prerequisite list that is one item longer on Kubernetes**

Docker Compose operators of self-hosted Claude Managed Agents gather two things on their upgrade machine, while Kubernetes operators gather three. The extra Kubernetes item is `pg_dump`. Common to both platforms are the archive of the release being installed, delivered as a `.tar.gz` file, and the program that the backup commands use for encryption. That program is `age`, in version 1.4.0 or later.